A finance lead notices that report generation recurs constantly, that data validation invites mistakes, and that audit preparation takes specialized knowledge. Each trait marks a workflow worth considering for Claude's Agent Skills. The next moves are to map such workflows to roles in the organization and to decide which are Skill candidates. In the enterprise Skill lifecycle, this work is the plan step, and it precedes create and review.